**An alias versus a thrown error for old names in `@anthropic-ai/sdk`**

When the old behavior of an option on the environment worker could not be honored at all, the Anthropic TypeScript SDK made passing that option throw. The option in question is `unrestrictedPaths`. A different case in the same repository, anthropics/anthropic-sdk-typescript, is the name `toolUse`, which has an older alias that the SDK retains and marks `@deprecated`. That alias is `toolUseBlock`.